Up to 72 hours is how long Claude Desktop on macOS holds back an automatic update restart while the keychain stays locked. The delay was introduced in v5.11492.0 on 2026-11-12. Not every restart is subject to it. Two settings produce timed restarts that go ahead whether or not the keychain is locked: `autoUpdaterEnforcementHours` and `installedUpdateEnforcementHours`.